**How many Keycloak users do five agents and three subagents need?**

*Self-hosted Claude Managed Agents. And should I delete the `default-roles-` role that Keycloak attaches?*

Eight. Keycloak doesn't check `agent_id` in workload authorization grants, so every agent and every subagent has its own user. Create each one with no group, and assign only the roles of that agent's scopes. The `default-roles-` role can stay.

Add users for all existing agents and subagents, using the IDs and scopes that the operator gives you. After the operator has set up their server, repeat the steps for each new one. Until that server setup is done, the deployment can refuse to save an agent that names the MCP server.